Of 62 security findings, 14 were refuted as false positives and 48 were confirmed; 9 of the confirmed ones were high, and 7 of those sat in an optional module that runs as root. The same trial yielded 88 rules, 2 of them critical, and a six-phase plan for moving from Perl to Python and FastAPI that left replacement by an existing product open as the alternative. These were the results of the code-modernization plugin for Claude Code on AWStats, about 43,000 lines of Perl.